An immunologist is combining blood samples sequenced on different days. In her first attempt the cells still cluster by sequencing run. A labmate, merging his own samples, has the opposite complaint: the merge has gone too far.

The quick-diagnosis table in the scvi-tools troubleshooting guide, from Anthropic's bio-research plugin, treats these as separate symptoms with separate fixes.

When batches do not mix, the likely cause it gives is too few shared features. The quick fix is to increase the number of highly variable genes (HVGs) and to check how much the genes overlap between batches. That is the immunologist's path.

When there is over-correction, the likely cause is integration that was too aggressive. The quick fix is to use scANVI, a scvi-tools model, with labels. That is the labmate's path. Both causes are listed as likely rather than certain.